Priya, a knowledge manager at a regional firm, keeps a document of places her team gets shared legal skills from, plus a few they avoid. She would rather not retype it. The `cold-start-interview` skill in the `legal-builder-hub` plugin (anthropics/claude-for-legal) asks for exactly this before its five practice questions: does she already have a list of community-skill registries she watches, or an allowlist or blocklist of skill sources?

She can paste the contents, share a file path, or say "no" to have the default added. If she uploads a file, the skill instructs Claude to read it, extract the registry URLs and allowlist/blocklist entries, confirm what it found, write `allowlist.yaml`, and summarize the result in her profile. This matters because `/legal-builder-hub:skill-installer` reads `allowlist.yaml` before fetching anything and, in restrictive mode, blocks any unlisted source.